Rendering 3D graphics in the browser is the job of the JavaScript library behind a demo viewer in the Claude marketplace. The viewer is the Three.js 3D Viewer plugin, and its listing describes the library it is powered by as "a popular JavaScript library for rendering 3D graphics in the browser." That library is Three.js, whose name also appears in the plugin's title.